**Since my admin session, this terminal's calls bypass our proxy. Why?**

*I followed a colleague's notes for getting an `org:admin` token for Anthropic's Admin API. It worked, but now nothing from this shell shows up in the proxy logs.*

The notes likely included this step, and rightly so:

```bash
unset ANTHROPIC_BASE_URL
export ANTHROPIC_AUTH_TOKEN=$(ant auth print-credentials --profile admin --access-token)
```

`ANTHROPIC_BASE_URL` has to be cleared before the export, or a proxy or gateway named there receives the admin token. The side effect is that the shell's calls skip that proxy until the variable comes back. Once the admin work is done and `ANTHROPIC_AUTH_TOKEN` is unset, set `ANTHROPIC_BASE_URL` to its previous value, or close the shell.